On his first day at a tutoring startup, an operations engineer is asked to fill in the credentials for the iOS video feature, and nobody remembers where the previous engineer found them. The Video SDK iOS reference in the Zoom plugin (partner-built, in Anthropic's knowledge-work-plugins repository) gives one location for both values he is missing: Zoom Marketplace -> Video SDK app -> App Credentials.

According to that reference, `ZOOM_VIDEO_SDK_KEY` is required and is used as part of the Video SDK app credential pair. `ZOOM_VIDEO_SDK_SECRET` is found in the same place. He opens Zoom Marketplace, goes to the company's Video SDK app, opens App Credentials, and copies both values. The secret is marked "Yes (server only)", so he sets that one on the server.